**After adopting `computer_toolset_20260801` on Claude Opus 5.6, how does my C# agent know which action Claude wants, and does the result I return need anything new?**

Look at the name of each `tool_use` block, the response block in which Claude requests a tool call. With this computer use toolset, the action is in the block's `name` field, which is `Name` in the C# and Go SDKs. Stop reading `input.action`.

The result does need an addition. Each block has a `toolset_name`, and you echo that value on the result that answers the block. The field is `ToolsetName` in C# and Go, and `toolsetName` in Java and PHP. When a turn contains several blocks, copy the value from each block to its matching result.